**Q: Someone said the code review in Anthropic's Engineering plugin isn't just pass or fail, and that there's a third outcome. True?**

True. The code-review skill in the Engineering plugin of anthropics/knowledge-work-plugins ends its report with one of three verdicts: Approve, Request Changes or Needs Discussion. The last section of the skill's markdown output template shows the options like this:

```markdown
### Verdict
[Approve / Request Changes / Needs Discussion]
```

Needs Discussion is the third outcome you heard about. The Verdict section comes after the report's other four sections, which are Summary, Critical Issues, Suggestions and What Looks Good.